**The Sigma Connector for Claude: From Question to Shared Dashboard**

The Sigma connector is an entry in the Claude marketplace, found at claude.com/marketplace/plugins/sigma-connector, where it carries the tagline "Query, search, and explore your data with Sigma" and an "Add to Claude" button. Its purpose is to bring data held in Sigma within reach of a Claude user. Exploring that data, searching it and querying it all happen directly from the Claude interface.

Questions are asked in ordinary language. The marketplace listing says that users can perform detailed analysis using natural language and "seamlessly uncover insights without writing SQL." SQL is the query language that the user would otherwise write, and the listing's claim is that the connector makes writing it unnecessary for this analysis.

An analysis can also be kept and passed on. Once the exploration has produced something worth saving, the user can have Claude build a Sigma workbook. The workbook saves the analysis in a dashboard, and that result can then be shared with other people.

The listing compresses this sequence into three verbs: "Ask, build, and share so you can act faster on your data." Asking corresponds to the natural-language exploration, searching and querying. Building corresponds to the workbook that Claude creates on request, and sharing corresponds to giving others the saved dashboard.